**Q: I define custom tools with the `tool()` helper. How do I mark one as read-only, or flag that another is destructive? Claude Agent SDK for TypeScript.**

Use annotations. Version 0.2.27 of the Claude Agent SDK for TypeScript added optional `annotations` support to the `tool()` helper function for specifying MCP (Model Context Protocol) tool hints. Four hints were named in that release:

- `readOnlyHint`
- `destructiveHint`
- `openWorldHint`
- `idempotentHint`

For your two cases, `readOnlyHint` fits the read-only tool and `destructiveHint` fits the destructive one. Annotations are optional, so a tool can still be defined without them. You need version 0.2.27 or later to pass them.